An error response does not always mean that a Slack channel was left without Claude Tag setup. If only the `settings` part of the request is refused, the caller receives that refusal, but the channel remains set up and has no setting stored. Its identifier is found in `details.slack_channel_id` of the error. This follows from setup and settings being separate steps in the beta Claude Tag API's Set Up Slack Channel endpoint, `POST /v1/organizations/claude_tag/slack_channels`.